**My SQL assistant needs the latest query and error text exactly as typed. Does summarizing rule that out?**

*A paraphrased stack trace is useless for the next fix.*

It doesn't. Both beta kinds of Claude API compaction, which replaces older turns with a summary Claude writes, can leave the newest turns intact. With compaction on demand, use the option that keeps recent turns: the summary covers only the older part of the conversation, and the last few turns reach Claude word for word. With compaction at a token threshold, you pause after compaction and reinsert those turns yourself.

The methods differ on models with preserved thinking. On-demand compaction can keep the thinking in those turns under specific conditions, while threshold compaction cannot.